An infrastructure administrator at a logistics company runs a Claude apps gateway that sends developers' requests to several upstreams, the backends that serve them. One upstream is paid for by the data team, and he wants only that team's requests to land there. His worry is failover: when another upstream goes down, everyone else's traffic might spill onto the data team's backend.

The fit is the optional `groups` list that Claude Code 2.1.314 (October 30, 2026) added to Claude apps gateway upstreams. He lists the data team's IdP group, meaning its group in the company's identity provider, under `groups` on that upstream. From then on, only developers in the listed groups are sent to it. The restriction applies on failover too, so a developer outside those groups is not routed there when a different upstream fails. Because the list is optional, he adds it only where he wants the limit.